The Lovable plugin is a listing in the Claude plugin marketplace on claude.com. It connects Claude Code to Lovable's AI-powered app builder, so that a user can build full-stack Lovable apps, iterate on them, deploy them and manage them without leaving Claude Code. The listing names four common workflows that the plugin adds focused commands for: creating new apps, sending change requests, managing Cloud Postgres databases and publishing to live URLs.